**Fact-check notes on a draft blog post about Claude Mythos 5**

An engineer submitted a post for the company blog. The technical editor returned four notes.

*Draft:* "The ID `claude-mythos-5` is the same everywhere, so switching clouds needs no change."
*Note:* That holds for four of the five platforms: the Claude API, Microsoft Foundry, Claude Models on Google Cloud (Google managed) and Claude Models on Google Cloud (Anthropic managed). Amazon Bedrock uses `anthropic.claude-mythos-5`. Please add the exception.

*Draft:* "We tune reasoning depth on Mythos 5 with `budget_tokens`."
*Note:* `budget_tokens` belongs to extended thinking, the manual mode on earlier Claude models. Thinking on Claude Mythos 5 is adaptive and always on: the model decides how much to think, and the effort parameter steers it. Describe your effort setting here.

*Draft:* "For long reports, add the `output-300k-2026-03-24` header."
*Note:* This beta header allows up to 300k output tokens, but only on the Message Batches API and only for Claude Opus 5.5, Opus 5, Opus 4.8, Opus 4.7, Opus 4.6, Sonnet 5.5, Sonnet 5, Sonnet 4.6 and Haiku 5.5. Claude Mythos 5 is absent from that list, and its stated maximum output is 128K tokens. Cut the sentence.

*Draft:* "Prompt cache reads on Claude cost a tenth of the input price."
*Note:* Name the model. On Claude Mythos 5 the ratio is 10%, or $1 per million tokens. Claude Opus 5.5, Opus 5.6, Sonnet 5.5 and Sonnet 5.6 charge 5% of base input. Claude Mythos 5.1, Mythos 5.2, Fable 5.1 and Fable 5.2 charge 2.5%.